**I figured every tool in the Klue connector for Claude starts with "klue-". Do the deal tools follow that pattern?**

They don't. The five deal tools in the Klue connector, as listed in the Claude marketplace, use the prefix `deals_`, and the words after the prefix are joined with hyphens:

```
deals_find-opportunities
deals_get-buyer-requirements
deals_get-competitors
deals_get-recent-deal-tips
deals_get-deal-tip
```

One is a find tool for opportunities, and the other four are get tools for buyer requirements, competitors, recent deal tips and a deal tip. The connector's other tools start with `klue-cards_`, `klue-content_` or `klue-answers_`.